The Message Card Components Reference is a Markdown file in Anthropic's `anthropics/knowledge-work-plugins` repository on GitHub, stored at `partner-built/zoom-plugin/skills/team-chat/references/message-cards.md`. It belongs to the team-chat skill of the partner-built Zoom plugin, a Claude plugin for planning, building, and debugging Zoom integrations. The file describes itself as a "Complete reference for building rich interactive messages in Zoom Team Chat chatbots." Its contents cover the JSON structure of a chatbot message, a catalog of the components that a message can contain, and complete example cards.